**N×R rows in `vN/results.jsonl`**

`vN/results.jsonl` holds the results of one `/claude-api hillclimb` round, in which a Claude-powered app is scored against a fixed eval. For N cases repeated R times each, a finished round leaves N×R rows in the file, and `vN/summary.json` exists alongside it. Both conditions should be confirmed on disk first, and the runner's completion notification trusted only afterwards. An eval with 25 cases and 4 repetitions, for instance, should show 100 rows.